# How to restore the Claude for Outlook model menu on an `anthropic`-format gateway

An organization can route the Claude Office add-ins through an LLM gateway such as LiteLLM, Portkey, or Kong. These steps are for an IT team whose gateway uses the default `gateway_api_format: anthropic` and whose Outlook users see failed messages, no model menu, or both. Claude for Outlook needs a Claude Opus model at version 4.7 or later, or a Claude Sonnet model at version 5 or later.

1. **Pick an ID that Outlook accepts.** Serve Claude Opus 4.7 as `claude-opus-4-7`, or serve another supported model under its Anthropic model ID, such as `claude-opus-5`. A gateway alias qualifies only when it contains the whole Anthropic model ID of the supported model behind it, as `prod-claude-opus-4-8` does. Outlook reads the family and version from the ID, so keep both and write the version with hyphens.
2. **Serve and list the model.** Add it to the gateway under that ID, and return the ID from `GET /v1/models` for your users' tokens.
3. **Grant access.** Where the gateway restricts each key or team to a list of models, put the new ID on that list.
4. **Time the endpoint.** The model menu depends on `GET /v1/models` answering a user's token successfully within 5 seconds.
5. **Have users reopen the pane.** Each user closes the Claude pane, selects an email, and selects the Claude button again. The add-in fetches the gateway's model list on every pane load, so a change to the list needs no log-out.

If the gateway now lists the model and the menu is still absent, ask the user to restart Outlook, or to reload the page in Outlook on the web.